**Tabletop drill: a Claude Admin API key appears in a shared log**

Read each prompt aloud, collect answers, then compare them with the facilitator's notes.

**Prompt 1: "How much could this key reach?"**
*Notes:* Three signals show a Compliance API key's scopes: the prefix, the settings UI, and the text of any 403 `Missing required scopes` error. The **Scopes** column under **Keys** at `claude.ai/admin-settings/api-access` covers Compliance Access Keys. This drill's key is a Console Admin API key, which has no selectable scopes.

**Prompt 2: "Our exporter uses it. Can we rotate gracefully?"**
*Notes:* The outage-free order is to create a key with the same scopes, switch the integration, verify it, and delete the old key last, because deletion applies from the next request without a grace period. That order is for planned changes. A leaked key is deleted immediately, and the exporter fails until it has a new one.

**Prompt 3: "What did the key do?"**
*Notes:* Expect two Activity Feed queries. For Compliance API calls, pass `activity_types[]=compliance_api_accessed`, then keep entries in the client where `actor.type` is `api_actor` and `actor.api_key_id` matches. For Admin API calls, drop that filter and keep entries where `actor.type` is `admin_api_key_actor` and `actor.admin_api_key_id` matches. Watch for someone reusing the first ID in the second query; the two carry different prefixes.

**Prompt 4: "The first query found nothing. Are we finished?"**
*Notes:* No. Some Compliance API calls, successful ones included, produce no activity, so silence does not prove the key went unused. The third part of the response remains: rotate the downstream credentials that the key could reach.